**Attributes, Prices and Tags Compared in Bulk Edit Listings for Etsy**

Three skills in the Bulk Edit Listings for Etsy plugin, available in the Claude marketplace, share the prefix "bulk-edit". Each works on many Etsy listings at once, and each includes an approval step. They differ in the field they touch and in how the planned change is displayed.

| Skill | What it changes | What the seller reviews |
|---|---|---|
| bulk-edit-attributes | Category, colour, occasion or holiday | A preview, then approval |
| bulk-edit-prices | Prices, by percentage or to one fixed price | A before and after table, then approval |
| bulk-edit-tags | Adds tags, clears all tags, or sets materials | A preview, then approval |

The intended uses differ as well. A seller who needs to fill in attributes in bulk, or who wants listings moved into another category, is served by bulk-edit-attributes. Raising, lowering or setting prices across several listings belongs to bulk-edit-prices. When the same tag or material should appear on several listings, or seasonal tags are wanted, bulk-edit-tags applies.

Two boundaries are easy to misplace. Materials are set through bulk-edit-tags, even though the skill's name mentions only tags. Seasonal work is split between two skills: occasion and holiday are handled by bulk-edit-attributes, while seasonal tags are handled by bulk-edit-tags.